**Is `max_wait_seconds` a budget for the whole conversation?**

I read it as total waiting time, so I planned to add up all my jobs' durations. This is the async-tools wait tool on the Claude Messages API.

**Answer:** It isn't a total. `max_wait_seconds` sets the longest that a single wait can last, meaning one call to the wait tool (`wait_20261101`). Size it for one wait. The value has to be an integer number of seconds, at least `1` and at most `86400`, which is 24 hours. A half-hour limit looks like this:

```json
{ "type": "wait_20261101", "name": "wait", "max_wait_seconds": 1800 }
```

The field is optional. The API passes it to Claude without enforcing it, so your application applies the limit. Async tools need Claude Opus 4.8 or newer.